`sdktrace` is the alias given to `go.opentelemetry.io/otel/sdk/trace` when setting up console OpenTelemetry tracing for the Anthropic Go SDK. It supplies `NewTracerProvider` and `WithSyncer`. Three more OpenTelemetry imports join it without aliases: the `otel` package, the `stdouttrace` exporter that prints spans, and the `propagation` package.

```go
import (
    "go.opentelemetry.io/otel"
    "go.opentelemetry.io/otel/exporters/stdout/stdouttrace"
    "go.opentelemetry.io/otel/propagation"
    sdktrace "go.opentelemetry.io/otel/sdk/trace"
)
```